A rollout script that updates every team's tools for Claude in Slack shouldn't assume that each item in the list is editable. Some have contents that change only in claude.ai, so someone must make the edit there. These are the Bundles that the API can't change, a subset of Claude Tag Bundles (named sets of access such as connectors, repositories, and plugins). The Claude Tag API itself is a beta for Claude Enterprise organizations only.